**When does it actually pay to have a big Claude model hand work off to cheaper ones?**

Less often than you might expect. That design is called the orchestrator strategy: a frontier model runs the loop, plans, and dispatches bulk subtasks to lower-cost worker models. Anthropic's measurements found delegation ahead in just two situations.

The first is routine work with a long cost tail, measured on an easy slice of the BrowseComp benchmark using earlier models. The second is work too large for one context window, measured on an internal defect-search benchmark. If your workload looks like neither, those measurements give no evidence that an orchestrator will win, so test your single model at several effort levels before building one.